A solo developer prototypes a server-maintenance agent on the Claude API. She cannot list in advance everything it will need to do: read logs, move files, restart processes, query disk usage. After giving it shell access, she finds it handles all of these, but her attempt at an activity report yields only a column of raw commands.

Both results follow from how a bash tool works. A bash tool lets Claude issue shell commands, which gives it broad programmatic leverage to perform almost any action. That breadth suits an open-ended prototype. The cost falls on the harness, the code that receives and executes Claude's tool calls. It gets only an opaque command string, with the same shape for every action, so reading a log and deleting a directory arrive in the same form.

For the actions she needs to audit, she can define dedicated tools and keep bash for the rest.